**Q: Can I fetch a Managed Agents deployment by passing its name, like "Daily order report", or the agent's ID?**

The lookup goes by the deployment's own ID. Get Deployment, in the Claude API's Managed Agents beta, has exactly one path parameter: `deployment_id`. It is a string, and it is the unique identifier of the deployment.

```
GET /v1/deployments/{deployment_id}
```

A deployment is a configured instance of an agent, and it has an identifier separate from that agent's. In a sample response, the deployment's `id` is `depl_011CZkZcDH3vPqd7xnEfwTai`, while the agent that it runs has the ID `agent_011CZkYpogX7uDKUyvBTophP` and the `name` field reads "Daily order report". The first of those values is the one that belongs in the `deployment_id` position of the URL.